**Authorizing a Zoom app on a TV or kiosk**

TVs and kiosks are examples of devices that have no browser, and Zoom apps built for them have their own route in the partner-built Zoom plugin's `zoom-oauth` skill (Anthropic's knowledge-work-plugins repository). That route begins with an explanation in `concepts/oauth-flows.md`, moves to working code built on polling, and ends with device-specific errors in `troubleshooting/common-errors.md`. The approach the skill prescribes for this browserless hardware is the device authorization flow.